Publishing, the Claude Enterprise setting that governs member submissions to the organization library, doesn't remove anything already published when it is made stricter, for example from "Open" to "Requires review". Existing items stay in the library until an Owner removes them. After tightening, review the skills in heavy use against the new rule and remove any that don't meet it, keeping in mind that removing a skill from the library is permanent.